To check the open source license of one package by name, such as redis, or to scan every manifest in a project by pointing at its repo root, a user of Anthropic's claude-for-legal `ip-legal` plugin types a single slash command followed by the target:

```
/ip-legal:oss-review redis
/ip-legal:oss-review ~/code/my-project  # repo root — scan all manifests
```

A path to a `package.json`, a `requirements.txt` or an SBOM works as the argument too, and so does pasted text. The command runs the plugin's `oss-review` skill.